One connected account and one question, for example "How much could I save each month?", are all that Anthropic suggests for a first session. Setup instructions and an account of how data is used and kept can be found in the Help Center, with further privacy details in the Privacy Center. The entry point is Claude's sidebar, when Personal Finance in Claude shows up in it.